**Confirmation prompts in the Microsoft 365 connector (work or school account)**

Claude's Microsoft 365 connector asks for your confirmation before certain actions by default, in chat and in Cowork, when you aren't in "Automatically approve" mode. With a work or school account, the prompt appears each time Claude sends or forwards an email, sends a Teams message, sets an automatic reply, or creates, changes, deletes or responds to a calendar event. On Free, Pro, Max and Ultra plans, choosing Always allow for one of these tools lets Claude use it without asking again each time.